**Putting a finished thread away**

At a small publishing house, Adaeze maintains a manuscript tool built on Anthropic's beta Managed Agents API for Amazon Bedrock. Editors have asked for a "done with this" button that files away one strand of a session once they no longer need it.

The strand is a session thread, and the endpoint behind her button is Archive Session Thread. Its path is the thread's own address with `/archive` added at the end:

```http
POST /anthropic/v1/sessions/{session_id}/threads/{thread_id}/archive
```

Adaeze fills in `{session_id}` with the session's ID and `{thread_id}` with the ID of the thread to archive. The method needs attention: archiving uses `POST`, whereas the endpoints that list threads, get a thread, list a thread's events and stream a thread's events all use `GET`. A request helper that she wrote for those reads would need its method changed for this call.